Trade-in estimates on a car dealer's website should populate field by field while Claude Haiku 5.5 writes them, and the same assistant books inspections through schema-checked function calls. The front-end developer is modeling both progressive displays on Anthropic's streaming guidance.

Two pieces of that guidance don't describe this model. Streaming structured outputs, and the Streaming strict tool calls part of Strict tool use, cover only models later than Claude 5.5. They leave out Claude Mythos Preview and everything numbered 5.5 or lower, such as Claude Haiku 5.5 and Claude Fable 5.2. On those earlier models, structured outputs stream in smaller pieces than on later ones, so the display shouldn't be designed around the later behavior. One item does carry over: the Strict tool use warning about when to run tool calls applies to all models, so the booking code should follow it.